A resumption token is part of continuing a paused batch result in the Claude API when the request enabled Resumable Messages, which are in beta. A batch request that uses server tools (tools Anthropic runs, such as web search) can end with `stop_reason: "pause_turn"` after the agentic loop reaches its iteration limit. With Resumable Messages enabled, that result is continued in a later batch, and the token is sent together with the paused content.